A Business Associate Agreement (BAA) is one of two things an organization must have before it processes protected health information (PHI) through a HIPAA-ready Claude API integration. The BAA must be signed, and the organization must also be HIPAA-enabled. With both in place, PHI may be processed only through supported API features, which the feature eligibility table lists. Eligible organizations can review and execute the BAA, and enable HIPAA readiness, directly from the Claude Console.